# Design note: paths and hostnames that Claude Code turns down up front

Some Claude Code tools decide from a path or hostname that they won't proceed, before reading a file or sending a request. Three cases show how.

**Network paths for artifacts.** Claude publishes an artifact from a file with the Artifact tool. Looking up a path that names a network host contacts that host, and on Windows the contact can hand the host your credentials. Claude Code refuses the publish and leaves the file unread.

**Unconfirmed files in Cowork.** In a Cowork session on your machine in the Claude Desktop app, Claude Code may fail to confirm that a file named for an artifact is a regular file inside the connected folders. The path may lie outside them, pass through a symbolic link, or be spelled so that it can name a different file than it appears to. Reading from outside the folders or through a link needs an approval card, so a session that can't show one, such as a session set to skip all approvals, refuses with `Reading a local file from outside this session's connected folders, or through a link, needs the approval card, and no one can answer it in this Cowork session.` A file that couldn't be examined at all gets a message naming that failure, such as `cannot read file_path (ENOENT)`.

**Hostnames without a dot.** WebFetch, the tool that fetches URLs, makes no request for `http://localhost:3000` or `http://wiki/`. It answers `WebFetch cannot fetch localhost or other hostnames without a dot. To reach a local server, use Bash with curl instead.` Versions before v2.1.268 reported these URLs with a generic `Invalid URL` error.